An event-planning company receives vendor quotes as PDFs and spreadsheets, and its staff want a slide deck and a Word summary back. The developer has been stitching together a separate conversion service for each format.

The code execution tool on the Claude API lets Claude process and create files in a sandboxed Python environment. Its pre-installed file processing libraries are pyarrow, openpyxl, xlsxwriter, xlrd, pillow, python-pptx, python-docx, pypdf, pdfplumber, pypdfium2, pdf2image, pdfkit, tabula-py, reportlab[pycairo] and Img2pdf.

For this job, Claude could read quotes with pdfplumber and openpyxl, then build the deck with python-pptx and the summary with python-docx. To receive the outputs, prompt Claude to copy them into `$OUTPUT_DIR`, the directory whose top-level files are returned as `file_id` entries for retrieval with the Files API. Only pre-installed libraries are available, since the container has no internet access.